An internal tools developer at a hotel group is building the screen that reservation staff use to view a guest's browser. She would like to install a package and build her own interface, and she needs to know whether that is allowed or whether she must embed a ready-made one.

She is working on the agent role of the Zoom Cobrowse SDK. According to the `zoom-cobrowse-sdk` skill in Anthropic's knowledge-work-plugins repository, the agent is the support staff member who views or assists the customer, identified by `role_type` 2, and a JWT is required. Two integration paths exist: an iframe (CDN) or npm. The npm path is available to agents only in BYOP mode, short for Bring Your Own PIN. Outside BYOP, her staff open the Zoom-hosted desk iframe. A custom npm agent interface means adopting BYOP, covered in `examples/byop-custom-pin.md`.